Renters at a self-storage chain include college students on summer break, military families between moves and older couples who are downsizing. After the chain began routing tickets through the Claude API, a regional manager asked whether every one of these groups gets sent to the right desk equally often. The developer had spot-checked a few tickets once and had no better answer.

Bias mitigation is the criterion for this question. It measures Claude's fairness in routing across different customer demographics. The method is to audit routing decisions for potential biases, and to do it regularly instead of once. For each customer group, the developer computes routing accuracy, meaning the share of tickets correctly assigned on the first try. The suggested goal for Claude ticket routing is consistent accuracy across all customer groups, within 2–3 percent.